Resending a refresh token that might already have been used can end a customer's link, so Linked billing refresh code (Claude Platform OAuth, beta) keeps such connections on hold. The end of a suspension releases only some of them. A hold whose reason is `lost` stays in place, and one whose reason is `invalid_grant` can be cleared. The fields are `on_hold` and `hold_reason` in Python, `OnHold` and `HoldReason` in C# and Go, and `onHold` and `holdReason` in TypeScript, Java and PHP. The condition to test in Python is:

```python
tokens.hold_reason == "invalid_grant"
```